**Claude Code 2.1.308 as the oldest fallback**

Claude Code 2.1.308 became the oldest version on which a session starts when the app can't download the current one. Claude Desktop v19.28495.1 (2026-12-15) made this change for third-party (3P) deployments: sessions no longer start on anything older in that situation. If the network blocks the download, there are two fixes. Allow `downloads.claude.ai`, or use the offline installer on macOS and Windows.